https://github.com/anthropics/ClaudeForFoundationModels is the address of the `ClaudeForFoundationModels` GitHub repository. It holds three things for Claude for Foundation Models, the beta Swift package that brings Claude to Apple's Foundation Models framework: the source, a runnable example and the issue tracker. The same repository is the dependency added in `Package.swift`:

```swift
dependencies: [
  .package(url: "https://github.com/anthropics/ClaudeForFoundationModels.git", from: "0.1.0")
]
```